**Q: What are the rules for passing Claude Haiku 5.5 `thinking` blocks back on later requests? I'm designing our conversation store now.**

Design around two rules. First, keep each conversation append-only: add new turns at the end and leave earlier ones untouched. Changing an earlier turn invalidates the thinking blocks on Claude Haiku 5.5, which is a breaking change from Claude Haiku 4.5.

Second, track which account generated each conversation. Thinking blocks from Claude Haiku 5.5 work only in the account that produced them or in an account linked to it. That restriction matters only when you store conversations and replay them through a different account. In that case, replay each one through the account that produced it.